A container stores its Workload Identity Federation profile somewhere other than the standard location, and the Claude SDK has to be told where. Left alone, the SDK would look in `%APPDATA%\Anthropic` on Windows or in `~/.config/anthropic` on macOS and Linux. An environment variable is consulted before those defaults and, when set, becomes the configuration directory that holds the profiles: `ANTHROPIC_CONFIG_DIR`.